**Recreating a self-hosted Managed Agents Compose container without losing work**

Interrupted sessions and lost unsaved memories are the risks of recreating a self-hosted Claude Managed Agents server container too early. Avoid both by waiting until sessions are idle and their sandboxes have stopped. The shell matters as well: it should have no proxy variables and none that begin with `ANTHROPIC_`, `CMA_` or `SSL_CERT_`. Keep whichever `-f` options or `COMPOSE_FILE` value launched the stack originally. With those conditions met, recreate the `cma-server` service:

```bash
docker compose up -d --force-recreate cma-server
```